An existing Anthropic commitment can cover Claude usage in OpenArt, the Claude-powered AI video agent platform, and pay as you go is the other option. Some credits can't be applied to that usage, and a subscription charged by OpenArt, if there is one, is still billed separately. These terms belong to linked billing, a beta feature available to customers whose Claude Platform organization Anthropic bills directly and who link it in OpenArt.